`client.beta().agents().create(...)` can define a GitHub assistant for Claude Managed Agents (beta) in a single Java call. This agent runs on `claude-opus-5-6` and has one MCP server declaration plus two `addTool` entries: the agent toolset and the MCP toolset.

```java
var agent = client.beta().agents().create(AgentCreateParams.builder()
    .name("GitHub Assistant")
    .model(BetaManagedAgentsModel.of("claude-opus-5-6"))
    .addMcpServer(BetaManagedAgentsUrlMcpServerParams.builder()
        .name("github")
        .url("https://api.githubcopilot.com/mcp/")
        .build())
    .addTool(BetaManagedAgentsAgentToolset20260401Params.builder()
        .defaultConfig(BetaManagedAgentsAgentToolsetDefaultConfigParams.builder()
            .permissionPolicy(BetaManagedAgentsAutoPolicy.builder().build())
            .build())
        .addConfig(BetaManagedAgentsWebFetchToolConfigParams.builder().enabled(false).build())
        .addConfig(BetaManagedAgentsWebSearchToolConfigParams.builder().enabled(false).build())
        .build())
    .addTool(BetaManagedAgentsMcpToolsetParams.builder().mcpServerName("github").build())
    .build());
```

Agents persist, so store `agent.id()` and keep this create call out of the request path.